**Number the diffs by severity or by file?** *Four preserved-thinking fixes for a Claude Haiku 5.5 bot: two shipped, one drafted, one changes behavior and has no eval.*

Neither. In the "Changes" section of a preserved-thinking migration report, the numbers follow the order of application. Each diff addresses one cause and shows the before-and-after break share, the fraction of conversations in which earlier thinking was invalidated.

Every diff also gets one of three tags. Your two shipped fixes are *applied and measured*, provided you re-ran the measurement. The drafted one is *proposed*, with its expected effect stated. The behavior-affecting fix without an eval is *needs an eval*, unless it is a safety fix, which that tag leaves aside. Ranking by damage happens in the causes table, which is sorted by reasoning lost.